**Runbook: a spreadsheet of Claude projects and their cost codes**

This runbook builds a sheet with one row per Claude Enterprise project and the tags, such as a cost code, that are set on it. It uses the Compliance API and a Compliance Access Key with the `read:compliance_user_data` scope. An Admin API key gets 403 Forbidden on the project endpoints.

**First load**

1. Call List projects and record each project.
2. If `has_more` is `true`, repeat the call with the response's `next_page` token in the `page` query parameter. The `first_id`/`last_id` cursors that chats and the Activity Feed use don't apply to this list.
3. Continue through short pages and empty pages. Either can occur while results remain, so the list is finished only when `has_more` is `false`.
4. Call Get project details for every project. List projects returns no tags, so this step can't be skipped.
5. Copy the `tags` object, which maps each tag key to its current value, for example `{"cost_code": "CC-4410"}`.

**Reading the result**

| Outcome | Action |
| --- | --- |
| `tags` has keys | Fill in the row. |
| `tags` is `{}` | Leave the cells blank. A deleted project or an organization that isn't eligible for tags also produces `{}`. The object is never `null`. |
| 503 error | The API couldn't read the tags. Retry with backoff. |

**Refreshing**

Editing a tag might leave the project's `updated_at` as it was, so that field is a poor refresh trigger. Watch the Activity Feed for `claude_project_tags_updated` instead. The activity names only the IDs of the tag keys that changed, never their text or values, so fetch the project's details again to get the new values.